**`waitForRTMSWebhook(meetingUuid)`**

`waitForRTMSWebhook(meetingUuid)` returns a Promise in the RTMS (Real-Time Media Streams) bot example of the Zoom plugin, a partner-built Claude plugin in anthropics/knowledge-work-plugins. It registers a waiter in `pendingConnections` and rejects once `webhook_wait_timeout_ms` has passed without the `meeting.rtms_started` webhook. The error lists three possible causes: the meeting hasn't started, RTMS isn't enabled for the meeting, or the webhook endpoint is unreachable.

```javascript
const timeoutId = setTimeout(() => {
    pendingConnections.delete(meetingUuid);
    reject(new Error(
        `RTMS webhook not received within ${config.webhook_wait_timeout_ms}ms. ` +
        `Possible causes: ` +
        `(1) Meeting hasn't started, ` +
        `(2) RTMS not enabled for this meeting, ` +
        `(3) Webhook endpoint unreachable.`
    ));
}, config.webhook_wait_timeout_ms);
```